**Async tools do not extend tool time limits**

Async tools in Claude Managed Agents let the agent keep working while calls run, but each call keeps its time limit. Examples:

- `bash`: about 5 minutes.
- A custom tool served by `EnvironmentWorker` or by the session tool runner: 325 seconds.
- A custom tool that your own code answers without either helper: no limit.

The last option is the one to choose for longer work, with your client sending the `user.custom_tool_result` when the job finishes.